**Once an MCP task finishes, do I need a separate call to fetch the tool's output?**

No extra method is involved. In SEP-2663, the MCP Tasks Extension proposal created 2026-04-27, a server that finishes the work stores the final `CallToolResult` (the result of the original `tools/call`) and moves the task to `"completed"`. The next `tasks/get` response has that tool result inlined in the task object's `result` field:

```json
{
  "jsonrpc": "2.0",
  "id": 8,
  "result": {
    "resultType": "complete",
    "taskId": "786512e2-9e0d-44bd-8f29-789f320fe840",
    "status": "completed",
    "createdAt": "2025-11-25T10:30:00Z",
    "lastUpdatedAt": "2025-11-25T10:50:00Z",
    "ttlMs": 3600000,
    "pollIntervalMs": 5000,
    "result": {
      "content": [{ "type": "text", "text": "Hello, Luca!" }],
      "isError": false
    }
  }
}
```

The outer `result` is the JSON-RPC result holding the task, and the inner `result` is the tool's output.